**How does the clinical-trial-protocol skill in Anthropic's healthcare repo end? Is there a last step that pulls everything together?**

There is. The clinical-trial-protocol skill, part of the healthcare plugin in the GitHub repository anthropics/healthcare, finishes with Step 5, "Concatenate Final Protocol", defined in `references/05-concatenate-protocol.md`. This subskill is the final assembly step. Steps 2, 3 and 4 each write part of the protocol to their own section file, and Step 5 joins those files into one complete clinical trial protocol in markdown, saved as `waypoints/protocol_complete.md`. No new content is generated at this point, since all of the protocol text comes from the three earlier steps. The result is still a preliminary draft and does not count as FDA or IRB approval.